**Claude Fable 5.2: how much can I send in, how much comes back, and does it handle pictures?**

The context window of Claude Fable 5.2 is 1M tokens. Its maximum output is 128K tokens, and that figure is the limit for the synchronous Messages API.

As for pictures, they work in one direction. Claude Fable 5.2 takes both text and images as input, and what it returns is text. You could, for example, send a chart image along with a written question and get a written answer. Image output is not part of its listed capabilities, so plan on text for every response.